**A CSS question that looked like a file reference**

A web-design course sends sample student questions to Claude from a terminal with Anthropic's `ant` CLI. One question opens with `@media`, and that first character has a special meaning. Inside a stdin body or a structured flag value, `ant` replaces any string starting with `@` with the contents of the file it names. In those two places, a literal leading `@` is written `\@`, either unquoted or in single quotes:

```sh
ant messages create --model claude-opus-5-6 --max-tokens 1024 \
  --message '{role: user, content: [{type: text, text: \@media rules in my stylesheet never apply}]}'
```

The same mechanism is useful when the course's tutor agent needs instructions that are stored on disk. The file reference should be quoted:

```sh
ant beta:agents create --name "CSS Tutor" --model '{id: claude-sonnet-5-6}' <<'YAML'
system: "@./prompt.txt"
YAML
```